A laundry-pickup service has five Claude workspaces, and only two, driver dispatch and customer chat, should use its encryption key. The developer knows the rule in plain English and needs it as JSON.

In Anthropic's customer-managed encryption key (CMEK) setup, the rule is the `Condition` block of the `AllowAnthropicCMEKCrypto` statement in the AWS KMS key policy. The first array holds the Anthropic organization ID. The second holds one compartment ID, a workspace's identifier in the policy, for each workspace that uses the key. Here that makes two entries:

```json
"Condition": {
  "StringEquals": {
    "kms:EncryptionContext:anthropic:org_uuid": ["<ORGANIZATION_UUID>"]
  },
  "StringEqualsIfExists": {
    "kms:EncryptionContext:anthropic:compartment_uuid": [
      "<DISPATCH_COMPARTMENT_UUID>",
      "<CHAT_COMPARTMENT_UUID>"
    ]
  }
}
```

The three unlisted workspaces can't use the key. Both IDs go in before the key is attached to those workspaces, and a key that already protects data needs one more statement.